The current Claude tokenizer, which divides text into tokens, was introduced with Claude Opus 4.7. On it, 1M tokens equals roughly 555k words or 2.5M Unicode characters. Models that came before Claude Opus 4.7, including Claude Opus 4.6, fit about 750k words into 1M tokens. A given text therefore takes more tokens on the current tokenizer than on those earlier models.